**How specific can I get about features when asking Claude for a finance spreadsheet?**

Quite specific: you can list the features you want by name in the prompt. Options include sparklines, which are small inline trend charts, and data visualizations that show trends over time at a glance. You can ask for filtering and sorting so that individual invoices are easy to find, and for cell comments in which Claude adds context wherever it spots a nuance in the data. For example: "Include sparklines and charts of trends over time, let me filter and sort the invoices, and add cell comments where something needs explaining." For sparklines in particular, also mention the Python package `xlsxwriter` in your prompt, since that enables them.